**I thought the tool-enabling prompt on the Claude API was one fixed size per model. A teammate says our settings matter too. Who's right?**

Your teammate is. The system prompt that the Claude API adds to enable tool use varies with two things: the model, and `tool_choice`, the parameter that controls whether Claude must call a tool. The settings fall into two pairs. `auto` and `none` share one token count, while `any` and `tool` share a second one.

On every model that has both counts listed, the second is the larger. Claude Opus 5 uses 286 tokens with `auto` or `none` and 406 tokens with `any` or `tool`, a gap of 120 tokens. Both numbers assume that the request provides at least one tool.